**Plugin auto-updated, but my open Claude Code session still acts like the old version. Restart?**

A restart works, but you don't need one. Auto-update in Claude Code replaces the plugin copies stored on disk, and a session that is already running has to be told to pick them up. Type this in the running session:

```text
/reload-plugins
```

That loads the new plugin versions into the session you're in. If you skip the command, the updated versions load by the next time you start Claude Code. So use `/reload-plugins` when you want the new version during the current session, and otherwise leave it for your next launch.